**Design note: reviewing prompts across three Claude Sonnet versions**

A team that maintains prompts for Claude Sonnet 5, Claude Sonnet 5.5 and Claude Sonnet 5.6 needs a separate review list for each, because Anthropic publishes a prompting guide per model.

For Claude Sonnet 5, the comparison point is Claude Sonnet 4.6. Five areas differ: response length, effort and thinking-depth calibration, tool use triggering, literal instruction following, and design and frontend defaults. The Claude Opus 4.8 guide lists those same five topics and adds subagent control, which is useful to know if the team also runs that model.

For Claude Sonnet 5.5, the comparison point is Claude Sonnet 5, and the list is longer:

- effort calibration
- initiative and scope
- running without up-front thinking
- JSON output on reasoning tasks
- user-facing progress updates
- tool use in chat
- mid-turn user messages
- verification on coding tasks
- tool-call handling
- complex visual inputs
- safeguard refusals

For Claude Sonnet 5.6, the model-specific considerations are effort, reducing thinking, unrequested changes, research and long agent tasks, computer use, progress updates and reports, system prompt rules, formatting instructions and safeguard refusals.

A team moving from Claude Sonnet 5 to the smaller-named Claude Haiku line should not reuse these lists. Claude Haiku 5.5 has its own guide, written against Claude Haiku 4.5. It covers effort levels, search, JSON output with your own tools, early stopping in long agent prompts, verification on coding tasks, mid-turn user messages, system prompt adherence in chatbots and safeguard refusals.